Two hours was the average length of an investigation for one enterprise customer's security team. The same cases later yielded structured reports citing their evidence, together with response actions, in less than five minutes. Anthropic's customer case study attributes this before-and-after change to the team's adoption of Artemis, the AI-native protection platform whose investigation agents are powered by Claude.